**Fuzzy criteria and two versions to compare**

Judges answer "which of these two is better" more reliably than they position a lone output on an absolute scale. That matters when a team moves its Claude app to a new model, or tests a second version, and quality is hard to define. Instead of scoring both versions separately and taking the difference, the eval can show the judge the input and both outputs, usually the current system's and a baseline's, with an optional short rubric, and ask for the better one. This grader is pairwise blind comparison.